The window size shown in a `/context` report can be smaller than the model's full context window. Claude Code measures usage against a lower auto-compact window when one applies: for instance one that you configured, or the 200K boundary it puts on some models that have a 1M-token window. Otherwise it uses the model's context window. In the TypeScript Agent SDK's `SDKContextUsage` type (v0.3.232 and later), whichever window `total_tokens` is compared with appears as `raw_max_tokens`.

```typescript
// usage is an SDKContextUsage
const measuredWindow = usage.raw_max_tokens;
```